**If we confirm "no PHI" for Enterprise Frontier Safeguards now and our business changes next year, how stuck are we?**

Fairly stuck, for that organization. When you confirm in the Verification Portal that an organization doesn't process protected health information (PHI), Anthropic keeps a no-PHI record for Enterprise Frontier Safeguards (EFS, in beta on Claude Platform). While the record stands, PHI must stay out of the whole organization, and the organization can't turn on HIPAA readiness.

Only Anthropic support can remove the record. Removal carries risk, too: it can end the organization's access to EFS and make its API requests fail. If PHI workloads appear later, they belong in an organization that doesn't get EFS.